Mei, an infrastructure architect, is sketching how traffic will move once staff use Claude in Excel and Word. She has to know whether the company's proxy sits in the middle of each call or whether the Office apps reach the cloud provider themselves.

For Claude for Microsoft 365, that depends on the connection path the IT admin selects during deployment. On the LLM gateway path, every request goes from the add-in to the organization's gateway, which forwards it to the configured provider. On a direct connection (Bedrock direct, Vertex AI direct, or Foundry direct), the add-in reads the configuration that the admin provisioned, authenticates with the identity provider, and calls the model provider without an intermediary gateway. If Mei wants the proxy to handle each request, the LLM gateway path does that. End users see the same interface on every path.